Call Prep is a feature of the Common Room plugin for Claude, meant for use before any meeting. As described in the plugin's Claude marketplace listing, it pulls together four things: a company snapshot, profiles of the attendees, recent signals, and talking points. Signals, in the listing's usage, come from product usage, engagement and intent.